Getting readable output from Claude Sonnet 5.6 in Python takes a compliant request and a loop that skips anything other than text, since a response can open with thinking blocks. The request below sends no `thinking`, no sampling parameters and no prefill, and it sets effort to `medium`. The handling code tests `block.type` for each entry in `response.content` and also reads `response.stop_reason`.

```python
client = anthropic.Anthropic()

response = client.messages.create(
    model="claude-sonnet-5-6",
    max_tokens=4096,
    messages=[{"role": "user", "content": "Explain how a message queue works"}],
    output_config={"effort": "medium"},
)

for block in response.content:
    if block.type == "text":
        print(block.text)
print(f"Stop reason: {response.stop_reason}")
```